An analyst using Farid's MCP host stares at a frozen spinner while a big CSV file is processed. Farid wants to show live status without branching on whether each server can report it.

SEP-1686 (Tasks), the Model Context Protocol proposal created 2025-10-20, sketches a new low-level client method, `beginCallTool`, that starts a tool call and returns a `PendingRequest`:

```typescript
const pending: PendingRequest<CallToolResult> = await client.beginCallTool(
  {
    name: "analyze_dataset",
    arguments: { dataset: "large_file.csv" },
  },
  CallToolResultSchema,
  {
    keepAlive: 3600000,
  },
);

const result = await pending.result({
  onTaskStatus: async (task) => {
    await sendLatestStateSomewhere(task);
  },
});
```

The host assumes tasks are supported, and the SDK can handle the fallback case internally. `keepAlive` is the retention duration in milliseconds, and `onTaskStatus` receives each polled status. This TypeScript is non-normative pseudocode written against the v1 SDKs for the experimental tasks feature in the `2025-11-25` specification.